Extended thinking migration converts a Claude Messages API request from the deprecated fixed-budget mode to adaptive thinking. The edits are to delete `budget_tokens`, change the `thinking` type from `"enabled"` to `"adaptive"`, and select an effort level. Some behavior changes along with the move, so the converted request is not an exact equivalent of the old one. In Python, the `thinking` value changes like this:

```python
# Before
thinking = {"type": "enabled", "budget_tokens": 10000}

# After (also pick an effort level)
thinking = {"type": "adaptive"}
```